A developer building a scheduling tool for a dance studio chain wants her VM to provision its MCP tunnel credentials automatically, but she cannot tell where in the Claude Console to allow that.

MCP tunnels for Claude Platform (research preview) call this programmatic access: the setup component authenticates through Workload Identity Federation using a federation rule. Where she enables it depends on who creates the tunnel. If she creates it in the Claude Console, she turns on **Set up programmatic access** during creation. If the setup component will create the tunnel, she instead makes the federation rule directly on the Workload identity page at `platform.claude.com/keys/workload-identity`.

Either way she records two values, the federation rule ID and her organization ID, and exports them before running setup:

```bash
export ANTHROPIC_FEDERATION_RULE_ID=fdrl_...
export ANTHROPIC_ORGANIZATION_ID=00000000-0000-0000-0000-000000000000
```